**Decision guide: where and how to renew an MCP tunnel certificate on Docker Compose**

When the server certificate of a Claude Enterprise MCP tunnel on Docker Compose has expired or didn't renew, answer these questions in order. A research preview tunnel needs release 3.0.0 or later for this guide to apply.

**Is all of `data/` gone?** Docker can signal this with `bind source path does not exist`. Create the data directory again before anything else.

**Who issues the certificate, and which host is this?**

| Situation | Action |
| --- | --- |
| You issue the server certificate | Renew it yourself and skip the command below. |
| The tunnel's setup component issues it, and this is the first host | Renew here. |
| This is an added host that copies the certificate from the first host | Don't renew here. Renew on the first host if its certificate also needs it, then copy the new certificate over. |

**Did the last setup run fail?** If so, run setup again before renewing.

On the first host, run the renewal in the install's deployment directory:

```bash
docker compose run --rm -T setup renew-cert --output=dir:/data --renew-before=720h
```

**What does the log say?** The line `certificate renewal completed successfully` means that the renewal worked. The line `not yet due for renewal; skipping` means that more than 30 days remain on the certificate. Helm installs log the same two lines.

**What is left to do?** Copy the new certificate to any added hosts to put it in use there. Then check the renewal schedule, and correct whatever stopped the daily renewal or this run.